Google Kubernetes Engine (GKE) is the reference platform for deploying self-hosted Claude Managed Agents on Kubernetes. The documented procedure begins with an empty GKE cluster and finishes with a session running a tool inside a sandbox pod. Clusters other than GKE go through the same steps in the same way, although the cluster prerequisites change and a few Helm chart values are set differently.